`ANTHROPIC_CUSTOM_HEADERS`, the custom headers variable of the Claude Platform `ant` CLI, is filtered when a command passes `--profile`. In the latest version of `ant`, such API requests drop any `Authorization` or `X-Api-Key` line that the variable contains. The same requests also ignore `ANTHROPIC_API_KEY` and `ANTHROPIC_AUTH_TOKEN`. These rules apply unless a key or token is piped to the command.